**Q: Why does Anthropic's vendor contract review skill prefer small edits over rewriting a bad clause from scratch?**

The vendor-agreement-review skill, part of the commercial-legal plugin in Anthropic's claude-for-legal GitHub repository, instructs Claude to "edit at the smallest possible granularity." A redline, meaning the marked-up set of changes sent back to the other side, is treated as "a negotiation artifact, not a rewrite." The skill gives four objections to replacing a clause wholesale. It signals "we threw out your drafting." It comes across as aggressive. It makes the counterparty re-read the entire clause. And it throws away the portions of their drafting that were acceptable as written.